**Who can weigh in on changing a study's conduct**

Changing eligibility criteria and revising informed consent are the two examples an FDA draft guidance gives of revisions to how a study is conducted. Steering committees and data monitoring committees (DMCs) are named as parties that may possibly be involved in such decisions. The guidance, "Safety Assessment for IND Safety Reporting," is quoted in the Phase 2 and 3 protocol template bundled with the clinical-trial-protocol skill in the anthropics/healthcare GitHub repository, and it says the sponsor's safety assessment committee can take part in these decisions too.